**Do Anthropic's finance analysts need SQL or an engineer to build dashboards with Claude?**

No, according to Alice Fong's May 2026 article on Anthropic's finance team. She reports that in finance and strategy, analysts themselves build interactive forecasting and cohort dashboards from a prompt in Claude Cowork, with "no SQL or engineering involvement needed." A daily revenue and metrics digest also lands in leadership's Slack at 7 am. Fong lists these among examples of how the CFO organization uses Claude Cowork, and she notes that her colleagues across finance use many of the skills now packaged into Claude Cowork plugins for financial services.